**The RAG prompt template for ticket classification**

The retrieval-augmented generation (RAG) prompt in the Claude Cookbook guide "Classification with Claude" has three XML blocks: `<categories>` for the category definitions, `<ticket>` for the new ticket, and `<examples>` for similar labeled tickets retrieved from training data. Its last line asks for the label alone. Each retrieved item has the form `<example><query>"ticket text"</query><label>category</label></example>`. In Python, the placeholders are filled with `.replace`:

```python
prompt = (
    textwrap.dedent("""
    You will classify a customer support ticket into one of the following categories:
    <categories>
    {{categories}}
    </categories>
    Here is the customer support ticket:
    <ticket>
    {{ticket}}
    </ticket>
    Use the following examples to help you classify the query:
    <examples>
    {{examples}}
    </examples>
    Respond with just the label of the category between category tags.
    """)
    .replace("{{categories}}", categories)
    .replace("{{ticket}}", X)
    .replace("{{examples}}", rag_string)
)
```